Vendor agreements, NDAs and SaaS subscriptions are reviewed in Anthropic's Claude for Legal by three skills of the commercial-legal plugin, named vendor-agreement-review, nda-review and saas-msa-review. One command covers all three: `/commercial-legal:review`. The resulting review is a draft for an attorney to check. To turn a review into something written for business stakeholders, the plugin has a skill with no slash command of its own, called stakeholder-summary.